**Bucket was unwritable for three hours. It's fixed. Am I done?**

*EFS, customer-owned S3. Does the missing data show up by itself?*

You still have a step left: tell your Anthropic account team that the bucket works again. With Enterprise Frontier Safeguards (EFS, in beta) and a customer-owned Amazon S3 bucket, the threshold is about an hour. When Anthropic can't write to the bucket for longer than that, restore it as soon as you can and notify your account team twice: at once during the failure, and again when the bucket is working. If you skipped the first message, contact them now. Once the bucket is restored, Anthropic has to run a recovery, and that recovery isn't guaranteed to succeed.